`CreateWorkspace` belongs to the `aws-external-anthropic` IAM namespace of Claude Platform on AWS, and it operates on the account as a whole. `ListWorkspaces` shares that account scope. An IAM statement that pairs either action with a workspace ARN has no effect for that action, so both are granted on the wildcard resource:

```json
{
  "Effect": "Allow",
  "Action": [
    "aws-external-anthropic:CreateWorkspace",
    "aws-external-anthropic:ListWorkspaces"
  ],
  "Resource": "*"
}
```